# Code review: shell commands in an async-tools script

These commands were planned for a Claude Managed Agents session with async tools (beta, header `managed-agents-2026-04-01`) in a cloud environment. With async tools, the agent starts scripts that act through tool calls. Here one script makes three separate `bash` calls while a second script in the thread edits the same project.

```bash
# call 1
cd /work/app && export MODE=test
# call 2
./serve.sh &
# call 3
touch build.lock && ./build.sh > out.txt && rm build.lock
```

**Call 1 depends on shell state.** The working directory and environment variables can carry over between calls, even across scripts, so the second script might change them. The shell can also restart at any time. Set both inside each call that needs them:

```bash
cd /work/app && MODE=test ./build.sh > out.txt
```

**Call 2 assumes a predictable lifetime.** The background server can outlive the call's timeout or an interrupt, yet it can stop once the sandbox has received no calls for a few minutes, even with a script still open. It also won't keep the thread `running`.

**Call 3 assumes cleanup.** If the agent ends the script, or the server ends it at the memory limit on a thread's open scripts, the server ends the running command along with the background processes that this command started. The command gets no chance to clean up, so `build.lock` can remain and `out.txt` can be partly written. A later run should allow for both.

**The two scripts share files.** Calls can run simultaneously even when they change the same files, so the script shouldn't assume exclusive access. It shouldn't count on parallelism either, because the API doesn't guarantee that any two calls overlap.